**How do I score an attempt in desk_agent?**

Call `grade(item, recorded)`. In desk_agent, the eval behind the Claude Cookbooks latency cookbook, the assistant answers by calling a recorder tool, and `recorded` is the first such call, passed as `{"name": ..., "args": ...}`, or `None` if there wasn't one. The function strips out harmless differences of form and then compares the call with the task's answer key. You get back `correct` along with diagnostic keys such as `ids_missed` and `amount_ok`. Two cases are always marked wrong: an attempt that never called a recorder, and one that called the wrong recorder for its task.